# Decision Guide: Zoom Windows SDK Authentication Hangs or Times Out

An app that authenticates with the Zoom Meeting SDK for Windows waits for the `onAuthenticationReturn` callback. The questions below follow the Windows authentication guide in the Zoom plugin, a partner-built plugin in Anthropic's knowledge-work-plugins repository, and help when that wait does not end well.

**Is the callback firing at all?** Add a print statement to find out:

```cpp
void onAuthenticationReturn(AuthResult ret) override {
    std::cout << "CALLBACK FIRED! Result: " << ret << std::endl;  // Does this print?
}
```

If "CALLBACK FIRED!" never appears, the guide's diagnosis is that the app is not processing Windows messages. A missing Windows message loop is the most common reason for waiting forever with no callback. Two other listed causes are a network or firewall block and a JWT (JSON Web Token) in an invalid format.

**Did authentication time out, or return `AUTHRET_NETWORKISSUE` (code 5)?** Work through the connectivity checks. Confirm that the internet connection is up, open zoom.us in a browser, and inspect the Windows Firewall settings. Turning antivirus off temporarily is also suggested, as a test.

**Is the machine behind a corporate proxy?** In that case proxy configuration may be needed. An app that must work behind corporate proxies registers a network connection handler, and the order matters: registration comes after `InitSDK` and before authentication.

**No corporate proxy and no need for SSL certificate handling?** Then the network connection handler is unnecessary. The guide describes it as optional and says that most apps can skip the step.